An engineer maintaining a hotel booking chatbot wants to trace cache misses in long guest conversations. His first idea is to ask the Claude API for an explanation only on the turn where he suspects a miss and leave the earlier turns unchanged.

That plan does not fit how cache diagnostics works. The feature, out of beta on the Claude API, compares consecutive requests to find where the prompt prefix, the opening part of the prompt, diverged. A developer opts in by including the `diagnostics` object on a Messages request, and a fingerprint is stored only for requests that include that object. Turns sent without it leave no stored fingerprint. For this reason, Anthropic says to send the `diagnostics` object on every turn of the conversation, with `previous_message_id` set to `null` on the first turn.